Two Claude models share the work at a job-board startup: one screens listings and the other drafts cover-letter tips. The team lead wants the first week of January 2025 laid out day by day, with a separate figure for each model, and the developer has been copying numbers by hand.

One cURL request to the usage endpoint of the legacy Usage and Cost API replaces the copying:

```bash
curl "https://api.anthropic.com/v1/organizations/usage_report/messages?starting_at=2025-01-01T00:00:00Z&ending_at=2025-01-08T00:00:00Z&group_by[]=model&bucket_width=1d" -H "anthropic-version: 2026-10-21" -H "x-api-key: $ANTHROPIC_ADMIN_KEY"
```

`group_by[]=model` splits the token counts by model, and `bucket_width=1d` makes each time bucket one day long. Seven days match the default limit of 7 buckets for `1d`. This works for Claude Console organizations holding an Admin API key. Claude Enterprise organizations and Claude Platform on AWS use the Usage and Cost Analytics API (beta) instead, as should new integrations.